**Q: Where does `/code-review` fit in a normal pull request flow, and how would it work in CI/CD?**

In the standard workflow for Anthropic's Code Review Plugin, you create the PR and run `/code-review` locally, which outputs to the terminal. You read the feedback and make any necessary fixes, optionally run `/code-review --comment` to post the review as a PR comment, and merge when ready. In CI/CD, the command is triggered on PR creation or update with the `--comment` flag, and it skips the PR if a review already exists:

```bash
# Trigger on PR creation or update
# Use --comment flag to post review comments
/code-review --comment
# Skip if review already exists
```